**Reviewer flagged my download path**

*Code review question. My nightly Rust job saves a file Claude produced, and I build the destination from whatever the file is called on Anthropic's side. The reviewer wrote "don't do this" with no explanation. What's wrong with it?*

Your reviewer is thinking about overwrites. With the Files API in the Anthropic Rust SDK, a file that Claude created is written to disk like so:

```rust
client.files().download(file_id).await?.save_to(path).await?;
```

`save_to` overwrites `path`. When the destination comes from the file's own name, that name decides which local file gets replaced, and your job has no say in it. Have the application choose `path` itself, for example a location in the job's output directory with a name your code generates, and pass that value to `save_to`.